Plan, Design, and Build and test each have a defined time measurement in Anthropic's article "The path to an AI-native SDLC," used to find bottlenecks in the software development lifecycle (SDLC). Plan runs from request created to requirements approved, with data from the tracker. Design runs from requirements approved to spec approved, using the tracker or design docs. Build and test runs from ready to build to pull request (PR) ready for review, using the tracker and PR history.